Between appointments, a salon owner has about a minute to answer Claude, which is drafting a job post from her old one. She needs to understand quickly what is being asked and be able to say no without explaining herself.

The job-post-builder skill in Anthropic's Small Business plugin shapes its merge question, the one question Claude asks about gaps in a user's existing document, for a quick answer. The skill says the question should be short, specific about what is missing, and easy to decline. Its samples note what the document already has, name what is missing, and offer to add those parts or keep the current format. The job post sample reads:

> "Your existing JD has a responsibilities section and requirements list, but I didn't see an opening hook or a description of what success looks like in year one. Want me to add those, or keep it to your current format?"